Knowing which workload acted under which name on the Claude API is easier when the name exists apart from the key. A workspace API key offers no such split, because the key is the credential. Anthropic also provides an organization-level identity that holds credentials of its own, whether keys or federated tokens from Workload Identity Federation, and those credentials act on its behalf. It represents no person, so it cannot log in to the Console and has neither a password nor an email. That identity is the service account, ID `svac_...`.